`ThinkingConfigParam` is the configuration for Claude's thinking in the Claude Messages API. It is a union of four types, shown below. Support is not uniform: the model determines which `type` values are accepted, and it also determines what happens when a request omits `thinking`.

```
ThinkingConfigParam = ThinkingConfigEnabled or ThinkingConfigDisabled or ThinkingConfigBetweenTools or ThinkingConfigAdaptive
```